After configuring permissions for tools in Claude Managed Agents, a developer might ask which parts of an event relate to those policies. Two fields do. One is named `evaluation` and the other `evaluated_permission`. They go with the rest of the permission policy feature: per-tool config, policies on custom tools, and the types `auto`, `always_ask` and `always_allow`.